ABC Legal's AR-remittance agent, used in finance, parses a remittance email, builds the NetSuite payment-application file, posts it to Slack for one-click approval and then imports it. Finance also has a daily agent that gives a capitalize-or-expense verdict on each engineering ticket. In marketing, a Google Ads analyst agent posts a weekly recommendation for the channel lead. These agents are part of the legal document delivery company's fleet built on Claude Managed Agents.